**Valid JSON, no error, and no rule applied**

Oskar's script prints `{"permissions": {"deny": ["Read(//etc/secrets/**)"]}}` and exits cleanly. Claude Code starts without complaint, yet the deny rule isn't in effect.

The script is a `policyHelper`, the executable that Claude Code runs at startup to compute managed settings, and its output lacks the required wrapper. The settings must sit under a `managedSettings` key:

```json
{
  "managedSettings": {
    "permissions": { "deny": ["Read(//etc/secrets/**)"] }
  }
}
```

A bare settings object parses with `managedSettings` undefined. It applies nothing, and Claude Code reports no error, which is why Oskar saw no warning. More generally, a helper that exits `0` with an envelope that omits `managedSettings` contributes no managed settings, and the other managed sources apply as usual. Wrapping the object as shown makes the rule take effect.